"I saw half an answer on my screen before I cancelled, so where did it go?" a game designer asks Wen, who runs her studio's tooling. Wen pulls the transcript and finds an assistant message with nothing in it.

Wen is using the Compliance API's Retrieve local session messages endpoint, `GET /v1/compliance/apps/sessions/local/{local_session_id}/messages`. The message's `provenance` object, which describes where a turn's content came from, reads:

```json
{"type": "content_unavailable", "reason": "client_aborted"}
```

The reason `client_aborted` means that the client closed the connection or cancelled the request before the response completed, so the response was not captured for that turn. Any partial output already streamed to the client is left out, which is why the half answer the designer remembers is missing. Only assistant-role turns carry this reason, so Wen's tool should expect it on messages whose `role` is `assistant` and never on user messages.